A hobbyist's desktop photo organizer lets people log in with their Claude accounts and is registered as a public client. He copied sample code for submitting the login parameters ahead of the browser redirect, and now he is stuck on two fields that ask for a token he doesn't have.

He can drop them. In Sign in with Claude (beta), that call is a pushed authorization request to `auth.claude.com`, and a public client has no client assertion, the short-lived JWT that an identity provider issues. It leaves out both `client_assertion_type` and `client_assertion`. In Python:

```python
response = httpx.post(
    "https://auth.claude.com/v1/oauth/par",
    json={
        "response_type": "code",
        "client_id": CLIENT_ID,
        "redirect_uri": REDIRECT_URI,
        "scope": "openid email",
        "state": state,
        "nonce": nonce,
        "code_challenge": code_challenge,
        "code_challenge_method": "S256",
    },
)
```

The function that reads the assertion file is unnecessary too.